Priya tests a remote Model Context Protocol (MCP) server for a logistics company. She explores it in a browser in the morning and scripts checks from a terminal in the afternoon, and she expects to sign in separately for each tool, or to paste tokens between them by hand.

The MCP Inspector removes that chore. Remote MCP servers usually require authorization, so the Inspector implements the full MCP authorization flow, which is OAuth, in all three of its clients: the web app, the command-line client (CLI) and the terminal interface (TUI). The resulting tokens are shared on disk, which makes a login done once usable everywhere. Priya can complete the browser sign-in from the web client, then connect to the same server from the CLI or TUI with the tokens that the first login produced.